The Folder plugin in the Claude Marketplace includes one connector and six skills. The connector is also called Folder, and it connects to `mcp.folder.dev`. Each skill covers one kind of task with Folder files and folders. The skills are `folder-artifacts`, `folder-files`, `folder-onboarding`, `folder-selling`, `folder-sharing` and `folder-websites`.